Pattern 60 of the math-olympiad plugin's verifier patterns, the "Easiest-interpretation trap", concerns solving a trivial reading of a problem statement. To show what it catches, verifier_patterns.md cites 63 "technically correct" solutions, of which only 13 were "meaningfully correct". The file attributes the gap to solving the easiest grammatically valid reading of a problem instead of the reading that was intended.